Search results on Claude Platform, the feature that lets Claude cite your content from `search_result` blocks, is eligible for zero data retention (ZDR). The eligibility comes with one qualifier: restrictions apply to Covered Models. The data handling status is given for the `/v1/messages` endpoint with a `search_results` source, which is the Messages API route for this feature.